**Uploaded dataset, code execution on: is Delete file sufficient?**

*A user uploaded `sales.xlsx` to a claude.ai chat where code execution is turned on. I passed its ID to Delete file and it succeeded. Done?*

One copy is still there. When a file is uploaded to a chat with code execution on, the chat keeps its own copy for running code, and the Compliance API's Delete file leaves that copy in place. To remove it, delete each chat that uses the file:

```bash
curl --fail-with-body -sS -X DELETE \
  "https://api.anthropic.com/v1/compliance/apps/chats/claude_chat_01H5CWunD7RpVJ5bHa8RCkja" \
  -H "x-api-key: $ANTHROPIC_COMPLIANCE_ACCESS_KEY" \
  -H "anthropic-version: 2026-10-21"
```

This permanently deletes the chat, its messages, and its attached files. It is available to Claude Enterprise organizations and requires the `delete:compliance_user_data` scope. Check for `"type": "claude_chat_deleted"` in the response.